Score, latency and token counts show whether a change to an agent system was an improvement, but they do not by themselves show whether it broke something. A break is detected only if the eval holds a task positioned to notice it. This split into two questions served by one eval comes from the Baseline step, Step 1 of the skill in Anthropic's single-agent-loop-kit repository, which follows the baseline run with two checks that such tasks exist.